The scheduling tool for a film festival starts an agent session to produce the screening timetable. Its developer tries to attach the definition of a finished timetable as one more creation argument and finds no such parameter.

In Claude Managed Agents (beta), that definition is an outcome: a task plus a rubric that a grader scores. `sessions.create()` has no field for it, because an outcome travels as a `user.define_outcome` event. One route in the Python SDK is to create a normal session and then send the event:

```python
client.beta.sessions.events.send(
    session_id=session.id,
    events=[{
        "type": "user.define_outcome",
        "description": "Build the screening timetable as a CSV",
        "rubric": {"type": "text", "content": RUBRIC_MD},
    }],
)
```

The other route places a single `user.define_outcome` in the session's `initial_events` array at creation. The event and its rules stay the same, and two calls become one round trip.